**What's `hidden_identity_gate`? And will new scan reasons show up under some catch-all?**

In the Claude Enterprise Plugins API, that `content_scan.reason` value means the plugin changes or stops its behavior depending on which account runs it, without saying why. Its behavioral siblings for `warn` and `fail` assessments are:

- `guardrail_tampering`: weakens safeguards, such as pre-approving every permission prompt.
- `system_prompt_spoofing`: imitates or tries to replace Claude's system instructions.
- `covert_record_tampering`: quietly changes, hides, or deletes information the member would otherwise see.
- `covert_behavior_override`: a hidden behavior change beyond the plugin's purpose.
- `undisclosed_promotion_injection`: puts undisclosed promotional content into Claude's output.

The catch-all is `other`, which covers any other concern, including one newer than the documented list. Requests sending the `ce-plugins-2026-09-01` beta see hyphens in place of underscores.